Ines maintains a small HTTP wrapper that her logistics company's services use to call the Claude API. The wrapper only forwards headers from an approved list, and she has to decide which names to add for the call that lists Message Batches.

The List Message Batches endpoint (`GET /v1/messages/batches`, beta API reference) accepts three optional headers:

- `anthropic-version`, a string.
- `anthropic-beta`, an array of `AnthropicBeta` values.
- `anthropic-workspace-id`, a string.

A request to `api.anthropic.com` can carry the version header next to the bearer token:

```bash
curl https://api.anthropic.com/v1/messages/batches \
    -H 'anthropic-version: 2026-10-21' \
    -H "Authorization: Bearer $ANTHROPIC_API_KEY"
```

Ines adds all three names to her list and lets callers omit any of them. She types `anthropic-beta` as an array and the other two as strings.